A developer looking for collaboration calls in the Zoom plugin's Zoom Apps SDK API reference finds a Collaborate APIs category that holds one entry. The reference, kept in the `zoom-apps-sdk` skill in anthropics/knowledge-work-plugins, organizes `@zoom/appssdk` methods by category, and this category's only example sets the option `shareScreen: true`:

```javascript
await zoomSdk.startCollaborate({ shareScreen: true });
```

The method listed there is `startCollaborate(options)`.